**A cleanup script that fails only sometimes**

Every night, a recruiting tool tidies up its résumé screening sessions. Most cleanup requests work, some return 400, and checking for an idle status beforehand hasn't made the failures go away.

These are Claude Managed Agents sessions (beta) that use workflow runs, background executions of programs that the agent writes to direct many agents. While a run is open, archiving or deleting the session might return 400 whatever the session's status, and `error.details.error_code` can be `"workflow_run_open"`. The request might also succeed, which explains the mixed results. An idle session can still hold a paused run that is open.

The dependable sequence has two steps. First, ask the agent in a `user.message` to stop its runs, or wait until each run has ended, which `workflow_run.status_ended` reports. Then send the archive or delete request once the session is `idle`.